**How to Get a Zoom Server-to-Server OAuth Token in JavaScript**

Server-to-Server (S2S) OAuth is Zoom's flow for backend automation on your own account. These steps follow the OAuth guide in the Zoom plugin, a partner-built Claude plugin in anthropics/knowledge-work-plugins.

1. Put the credentials in the environment as `ZOOM_ACCOUNT_ID`, `ZOOM_CLIENT_ID` and `ZOOM_CLIENT_SECRET`.
2. Target the token URL, `https://zoom.us/oauth/token`. Zoom's other OAuth endpoint, `https://zoom.us/oauth/authorize`, is the authorization URL and is a separate address.
3. POST a form body with `grant_type=account_credentials` and your `account_id`, using `Content-Type: application/x-www-form-urlencoded`.
4. Authenticate with an `Authorization: Basic` header whose value is `CLIENT_ID:CLIENT_SECRET` encoded in base64.

The plugin's example uses `axios` for the request and `query-string` to encode the body:

```javascript
const axios = require('axios');
const qs = require('query-string');

const getToken = async () => {
  const response = await axios.post(
    'https://zoom.us/oauth/token',
    qs.stringify({
      grant_type: 'account_credentials',
      account_id: process.env.ZOOM_ACCOUNT_ID
    }),
    {
      headers: {
        'Authorization': `Basic ${Buffer.from(
          `${process.env.ZOOM_CLIENT_ID}:${process.env.ZOOM_CLIENT_SECRET}`
        ).toString('base64')}`,
        'Content-Type': 'application/x-www-form-urlencoded'
      }
    }
  );

  return response.data; // { access_token, expires_in, scope, token_type }
};
```

5. Read `access_token`, `expires_in`, `scope` and `token_type` from the response, and send the access token as a Bearer token on API requests.
6. Plan for expiry. The access token is valid for 1 hour and no refresh token is issued, so the backend requests a new token once the old one expires. The guide advises caching the token with a TTL (time to live).